**Our team runs Claude Code through Microsoft Foundry. Is Code Mode still out of reach for us in the terminal?**

Not if you are on Claude Code 2.1.331. That release added Code Mode support in terminal sessions on four platforms: Amazon Bedrock, Google Cloud's Agent Platform, Microsoft Foundry and Claude Platform on AWS. A Foundry setup is therefore covered, and so are teams on the other three.

Version 2.1.331 also improved Code Mode's tool search. When it turns up an MCP tool, it now shows more of that tool's description, including the tool's limits, formats and defaults.